A developer at a bike-share operator is exposing a private fleet-maintenance service to Claude. She tests on a laptop today and ships to a Kubernetes cluster next month, and she wonders whether she must copy credentials by hand in both places.

MCP tunnels on Claude Platform (research preview) reach private Model Context Protocol (MCP) servers and offer two ways to authenticate setup.

**Programmatic access** uses Workload Identity Federation: your stack mints short-lived API tokens from your identity provider, fetches the tunnel token, and registers a CA certificate automatically. Choose it when you have an OIDC identity provider, such as a Kubernetes cluster, cloud IAM, or SPIFFE.

**Manual credentials** are static: the tunnel token from the Claude Console, plus a server certificate signed by a CA you register there. Choose them when no OIDC provider exists, or when testing.

Manual suits her laptop; programmatic access suits the cluster.